**Sending read-only Bash commands to Git Bash on Windows**

On Windows, read-only Bash commands can run inside Claude Code itself. To have Git Bash execute them instead, on Claude Code v2.1.333 or later, set the environment variable `CLAUDE_CODE_DISABLE_IN_PROCESS_SHELL_READS` to `1`. From Windows CMD, `setx` stores the value for every session, after which you open a new terminal:

```batch
setx CLAUDE_CODE_DISABLE_IN_PROCESS_SHELL_READS "1"
```